An office manager who sometimes types "hello" or "test" into Claude.ai reads Anthropic's AI Fluency Index (February 2026) and suspects that throwaway messages like these dragged the numbers down. They were not part of the sample. Before measuring fluency behaviors, the researchers applied a screener, a filter that kept only substantive exchanges with multiple back-and-forths. It excluded four kinds of chat: greetings, single-word exchanges, test messages, and pure chitchat. The study analyzed 9,830 Claude.ai conversations that included several back-and-forths with Claude. When the manager quotes a percentage from the report to the team, the right framing is that it describes substantive multi-turn conversations from one week in January 2026, and not every chat opened on Claude.ai.